**Q: New to this. When I create a Claude API user profile, is `access_type` required, and how do I pick a value?**

It's optional, and the choice depends on what the customer gets from you. A user profile represents one end customer, and `access_type` records the relationship. If the customer purchases API access from you, set `access_type: "passthrough"`. If the customer uses a product you built on Claude, omit the field and the default, `application`, applies. In the Python SDK:

```python
reseller_client = client.user_profiles.create(
    name="Northwind Labs",
    access_type="passthrough",  # buys API access from you
)

app_customer = client.user_profiles.create(
    name="Maple Dental",  # uses your product; defaults to application
)
```

Store each returned `uprof_` ID on your customer record, because profile creation isn't idempotent.